**Reference card: the names involved in Claude's fallback credit (Messages API, beta)**

Fallback credit makes it cheaper to send a refused request to another Claude model. It works through a token: the refusal issues one, the retry returns it, and billing treats the conversation as if it had lived on the fallback model from its first turn, so caching isn't paid for twice. These are the identifiers you meet along the way.

**`fallback-credit-2026-07-01`**
The beta name. It belongs on two requests, the one that gets refused and the one that retries. In the Python SDK, pass `betas=["fallback-credit-2026-07-01"]` to `client.beta.messages.create`.

**`stop_details.fallback_credit_token`** (response)
The token issued with a refusal. Not every refusal has one. If it is missing and you retry anyway, server tools can execute again and be charged again.

**`fallback_credit_token`** (request)
The parameter that redeems the token. The retry must be the same request, addressed to a permitted fallback model, and sent no later than 5 minutes after the refusal.

**`stop_details.fallback_has_prefill_claim`** (response)
A flag that tells you whether the partial answer can be continued. When its value is `true`, append the refused `content` to the end of `messages` as a single assistant message. The fallback model resumes from that point, and server tools that have already executed are not repeated. If server tools ran and this flag is `true`, continuing is the only way in which the token works.

**`usage.fallback_credit`** (retry response)
The outcome of the redemption. A status type of `redeemed` means that the credited tokens moved from `cache_creation_input_tokens` to `cache_read_input_tokens`.